**Q: New hire here, writing our runbook for adding a customer to Enterprise Frontier Safeguards on Amazon Bedrock. What order do the first steps go in, and can I do them once for everybody?**

Onboarding is per customer. You repeat it for every end customer who uses Enterprise Frontier Safeguards (EFS), and you start only after that customer's S3 bucket and KMS key have been chosen or set up. It begins in this order:

1. Check that the end customer is eligible.
2. Create their user profile, which identifies them to Anthropic, and attest that they are on the eligibility list.
3. Create a Bedrock project for them.
4. Link the project to the profile.

These four steps open the process. Saving the bucket and key on the project and turning on EFS for the project come afterward.